Claude for Excel carries out native Excel operations when the user asks for them directly. It can sort, filter, edit pivot tables, apply conditional formatting, and create data validation dropdowns. The add-in is generally available on Pro, Max, Team, and Enterprise plans. Two capabilities are unsupported: data tables, and macros and VBA operations.